# Questions to Ask Before Adopting Claude's Centralized Management

Centralized management gives a company's parent organization, the entity representing it across its Claude Enterprise and Claude Platform organizations, a dedicated admin console. The questions below help a team decide whether and how to begin.

**Who is it for, and at what stage is it?**
Anthropic announced it as a beta on November 5, 2026. The intended audience was IT staff and admins working with Enterprise and API accounts.

**Can every company use it?**
Not at the beta launch. Some parent organizations and some organizations were not yet eligible, and Anthropic directed admins to check the setup guide before starting.

**Does a company with two identity providers have to choose one?**
No. Centralized management lets a company connect more than one identity provider.

**Are cross-organization Compliance API keys available?**
That depends on what sits under the parent. When the parent includes at least one Claude Enterprise organization, admins can create Compliance API keys in the console that read data across organizations. A parent made up only of Claude Platform organizations does not meet that condition.

**Who has to take part in setup?**
Setup has a proposal and an approval. An eligible admin from any organization under the parent visits admin.claude.com and puts forward the parent organization admins. If other organizations remain under the parent, their eligible admins then give approval.